Suppose a Claude for Government user wants Claude to make a deck or a poster with their brand's colors and type. In Claude Desktop, the way to supply those for Design and Slides is to add a design system on the user's own computer. Design and Slides are in beta, so keep their conditions in mind: administrators must enable them, and the app must be version 6.6395.0 or newer.